A more capable model can be the cheaper one per result. That happened in an October 2026 deep-pivoting test, where two models traced attacker infrastructure from the same alerts and Claude Opus cost less per domain found than Claude Sonnet. The finding is why Doppel, the company that ran the test and that defends enterprises against phishing and other social engineering, weighs model cost by cost per task completed instead of cost per token.